Priya runs operations at an accounting practice and is comparing ways to let Claude work with her clients' pay records. She worries that a connector might expose only a handful of actions, leaving her staff to finish most jobs by hand, so she looks for a figure on how much is covered.

For Check, a US payroll infrastructure platform, the Claude marketplace listing gives that figure: the server offers over 270 tools, grouped across 18+ toolsets. Both numbers are the listing's own claim, and both are stated as lower bounds, not exact counts. Those tools connect Claude to the Check Payroll API. If Priya wants a narrower slice of them, the same listing says the server supports per-toolset filtering for scoped access.